Blocking calls are off limits in the event-driven Java backend of a food-delivery service, yet it needs to list all its message batches, the grouped menu-translation requests it sent to Claude through batch processing. A `for` loop over results does not fit that style.

The asynchronous client of the Anthropic Java SDK handles it. Calling `client.async().messages().batches().list()` yields a `CompletableFuture<BatchListPageAsync>`. On that page, `autoPager()` returns an `AsyncStreamResponse`, which is consumed by calling `subscribe` with a callback. The callback receives each batch while further pages are fetched as needed:

```java
CompletableFuture<BatchListPageAsync> pageFuture =
    client.async().messages().batches().list();

pageFuture.thenAccept(page -> page.autoPager().subscribe(batch -> {
    IO.println(batch);
}));
```

This short form only processes items. Reacting to errors or to the end of the list takes an `AsyncStreamResponse.Handler<>` or `onCompleteFuture()`. Before JDK 25, write `System.out.println` instead of `IO.println`.